In a history-tutoring chat app, a conversation was handed to a backup model after a declined turn. The developer sees later turns still going to the first model, sometimes costing a refusal plus a retry.

Client-side fallback, the beta SDK middleware that retries refused Messages API requests on listed models, has a state object for this. It records the model that took over, so later turns skip the one that declined. The app creates one per conversation and passes it with every request. In Python the class is `BetaFallbackState`, and each call runs inside `with state:`.

```python
from anthropic import Anthropic, BetaFallbackState, BetaRefusalFallbackMiddleware

client = Anthropic(
    middleware=[BetaRefusalFallbackMiddleware([{"model": "claude-opus-4-8"}])],
)
state = BetaFallbackState()

with state:
    response = client.beta.messages.create(
        model="claude-opus-5-5",
        max_tokens=1024,
        messages=[{"role": "user", "content": "Why did siege warfare decline?"}],
    )
```

The same `state` is reused for that chat's next turn, while another student's chat gets its own.